**Checklist before the first full pass of a Claude app eval**

Use this list once the inputs and the grading method for a Claude-powered application are settled and the runner is written.

1. **The five jobs are covered.** The runner loads the inputs, runs the app against each one, grades each output, writes per-case results to disk and prints a summary line.
2. **The form matches the repository.** A script, a test file or any other shape is acceptable if it stays simple and follows the local idiom. A `scripts/` directory full of Click CLIs calls for another Click CLI, and an all-pytest codebase calls for a pytest test.
3. **The output has a home.** With no existing results layout, output goes to `.claude/hillclimb/<flow>/baseline/`, where `<flow>` names the flow under evaluation. The hillclimb loop, if it is run later, adds `v1/`, `v2/` and further siblings under the same parent. A layout that the team already likes can stay.
4. **Cases run concurrently, within a bound.** Something like an `asyncio.Semaphore` in Python, set near the account's rate limit, caps in-flight requests. A pass then takes minutes instead of hours, which is what makes iterating practical.
5. **A crash is survivable.** Rows are written as cases complete, and resume is idempotent.
6. **Four further safeguards are present.** They are a hard per-case wall-clock ceiling, jittered backoff on 429/overloaded responses with visible retries, explicit case-retry semantics, and a failure class on every failed attempt. Each is cheap to add now and expensive to discover missing in the middle of a run.
7. **The summary shows uncertainty.** A confidence interval is printed beside the headline score so that a reader can separate signal from noise.